**Q: I want Claude to work inside web pages for me. A colleague whose experience stops at Claude Opus 4.6 says there's no tool made for that. Still true?**

Not on Claude Opus 5.6. That model supports the browser use tool, which is meant for tasks inside webpages. Your colleague's view fits the model they know: support for the tool is one of the changes that arrived in releases after Claude Opus 4.6.

The same goes for Messages API code that migrates from Claude Opus 4.7, 4.5 or 4.1, where the browser use tool is new as well. If your task takes place within a webpage, look at this tool once you've moved to `claude-opus-5-6`.